Anthropic's Claude Code modernization offering is said by the company to accelerate time-to-value, the time it takes for the work to start delivering benefit. Under the heading "Proven methodologies," Anthropic credits proven approaches to modernization, refactoring and mitigating technical debt. It also says its ecosystem partners help provide comprehensive solutions that accelerate time-to-value further.